**`url_policy`: written by you, called by the SDK**

`url_policy` (TypeScript: `urlPolicy`) carries a policy that the developer writes for Claude's beta SDK browser toolset. Before each `navigate` to a URL, the SDK calls it.

```python
MyBrowser(backend, url_policy=url_policy)
```

Here `MyBrowser` is your driver class, the code that operates the browser. The policy's view stops at `navigate`. Requests a page makes, links Claude clicks and redirects all go unchecked by it. To cover those, intercept requests in the driver.